**The `block_not_recorded` error code**

`block_not_recorded` is an error code that the Claude API's Set Connector Request Block endpoint returns with HTTP status `503`. It means that every member waiting on the directory connector was denied but the Connector Request Block, which stops further requests, was not recorded. Repeating the call finishes it. There is one exception: if the connector directory has stopped showing the connector in the meantime, the repeat returns `404`, and denying its Connector Request with `block` sets the block instead. The endpoint is in the beta Connectors API for Claude Enterprise organizations.